The engineer behind a video captioning service already uses the tool runner from Anthropic's SDK for his Claude agent. Transcoding a long video is slow, and he wants that job to carry on in the background while Claude handles other tool calls. He looks for a tool runner option that turns this on.

What he wants is async tools, the Claude Platform feature in which a slow call gets a running result first and its final result later. The SDK's tool runner doesn't support async tools. A loop that uses them has to call the Messages API itself.

He still creates a client with the SDK, such as `anthropic.Anthropic()` in Python. His own code then starts the transcoding, answers Claude's calls to the `wait` tool, sends the late result, and ends any call that it stops. He also checks that his model is among those that support async tools.